**Avoiding VPN configuration, firewall rules, and dependency management**

A team that wants to ship an MCP integration for Claude Desktop without setting up cloud infrastructure, configuring a VPN, or writing firewall rules should look at local packaging instead of a remote connector. So should a team whose users need to install in one click, rely on a bundled Node.js runtime, and manage no dependencies. The format that meets these needs is the MCP Bundle (MCPB), distributed as a `.mcpb` file.